# How to route a museum archive's holdings to the right Voyage AI call

A museum is building a Claude-based research assistant over scanned exhibition catalogs, recorded curator talks and book-length oral history transcripts. The embeddings come from Voyage AI by MongoDB, a third-party provider, and this material calls for methods other than `embed()`.

**Step 1: Separate mixed media from long text.** Scans and recordings go to a multimodal model. Transcripts, which will be searched passage by passage, go to a contextualized chunk embedding model.

**Step 2: Pick the multimodal model by media type.** `voyage-multimodal-3.5` can vectorize interleaved text, images and videos, so it covers the curator talks. The earlier `voyage-multimodal-3` works with interleaved text and content-rich images, for example screenshots of PDFs, slides, tables and figures. The newer model offers 256, 512, 1024 (default) and 2048 dimensions, while the older one is limited to 1024. Both have a context length of 32,000 tokens.

**Step 3: Call `multimodal_embed()`** for either multimodal model.

**Step 4: Use `contextualized_embed()` for the transcripts.** A chunk that reads "she moved the workshop that spring" says little alone. `voyage-context-4` produces a vector per chunk that captures the full document's context, so archivists don't have to augment chunks with metadata by hand. `voyage-context-3` is its previous generation and is called the same way.

**Step 5: Count tokens before sending a transcript.** With either contextualized model, the 120,000-token limit applies when `enable_auto_chunking` is set to `true`. Without that setting, the total across all inputs has a ceiling of 32,000 tokens. A 70,000-token oral history therefore needs auto-chunking enabled to be sent whole.